**Timeline of one meeting on the event plane of the Zoom plugin's architecture**

The distributed meeting architecture in the partner-built Zoom plugin (anthropics/knowledge-work-plugins) keeps REST creation and update calls on a command plane, while webhook ingestion and asynchronous projection run on an event plane. This illustrative sequence follows one meeting through the plugin's `ingestWebhook` and `projectEvent` examples.

**First, the meeting starts.** A `meeting.started` webhook passes signature verification; a failed check would have drawn 401 `invalid_signature`. The handler publishes it to `zoom.webhook.raw` before answering 200. `projectEvent` then sets the status to `in_progress`.

**Next, someone joins while the queue is down.** The durable write fails, so the handler returns 503 `queue_unavailable`. That non-200 reply triggers Zoom's retry, and the redelivered `meeting.participant_joined` raises the participant count by one.

**A duplicate arrives.** At-least-once delivery can repeat an event. `projectEvent` builds a key from the event name, `event_ts` and the object's `uuid` or `id`, finds it already stored, and returns.

```ts
const dedupeKey = `${evt.event}:${evt.event_ts}:${evt.payload?.object?.uuid || evt.payload?.object?.id || 'unknown'}`;
```

Dedupe entries are kept for 86400 seconds.

**The participant leaves.** `meeting.participant_left` lowers the count by one, with zero as the floor.

**The meeting ends.** `meeting.ended` changes the status to `ended`.

**Last, a late event shows up.** Its `event_ts` is older than the stored `lastEventTs`, so the stale event guard marks it and leaves the state unchanged.

```ts
if (evt.event_ts < current.lastEventTs) {
  await dedupe.put(dedupeKey, { stale: true }, 86400);
  return;
}
```